**Evaluating Text to SQL systems**

Text to SQL evaluation measures how well a system turns natural-language questions into SQL, and the Claude Cookbook guide "Text to SQL with Claude" (September 23, 2024) cautions that it isn't always straightforward. A query may be written correctly and still return the wrong answer. Another may work without being the best way to reach the result. Difficulty also varies: some queries are simple and easy to generate, while others are very complex. The guide's tests therefore differ in difficulty and check several dimensions.